**Q: Given a workspace ID and a channel ID from Slack, what's the cheapest check for "is this set up in Claude Tag"?**

Filter a list request by those Slack IDs. In the Claude Tag API (beta, Claude Enterprise organizations only), the filters are:

- **List Slack Channels:** `slack_workspace_id`, which is required, and `slack_channel_id`
- **List Slack Workspaces:** `slack_workspace_id`

When you send every parameter listed for the request and one item comes back, the channel or workspace is set up, so Claude Tag holds a settings record for it. That item also translates the ID for you: it carries the `slch_` or `slws_` ID that Get Slack Channel or Get Slack Workspace expects. A Slack channel ID alone isn't enough, because the channel list requires the workspace ID.